A developer building an inventory-forecasting assistant on the Claude API reads a report that, in one of Anthropic's own products, the cache survives a certain settings change. She is about to design her request flow around that claim.

Such reports come from first-party product surfaces, and they do not transfer to API customers, because the serving path differs. A statement about keeping the prompt cache that holds in a first-party product may not hold for her API requests.

The way to settle it is an API-side probe. She sends requests through the API with and without the change and compares `cache_read_input_tokens` in the responses. Probing can give a clear answer: one raw-API probe on a current top-tier Claude model found the full prefix re-billed on 3 of 3 top-level effort switches and on none of 9 same-effort continuations. Her design should rest on what her own probe shows.